The tres-rollup-rules skill in the TRES Finance plugin for Claude Code sets a rough size guideline for rollup candidates. After sub-transactions are grouped by wallet, asset key, platform and direction, the skill says that groups under about 50 sub-transactions are rarely worth a rule. A rollup rule here means one that consolidates repetitive sub-transactions into a single entry per interval.